**First steps after a user asks a question in an MCP application**

A user types "What repositories do I have?" into an application whose server holds a Model Context Protocol (MCP) client. The server doesn't pass the question to Claude right away, since Claude has to be given the available tools along with it. It obtains them through the MCP client, which runs a `ListToolsRequest`/`ListToolsResult` exchange with the MCP server. With the query and the tools both in hand, the server makes what is called the initial Claude request.